Before writing any logic for a community radio station's playlist assistant, a volunteer has to add the right dependency to a fresh Go project. He guesses at the import line from the repository's name and isn't sure that the path is complete.

The Anthropic Go SDK used for Claude Managed Agents has a module path that ends in `/v2`. He installs it with:

```bash
go get github.com/anthropics/anthropic-sdk-go/v2
```

The same suffix appears in the imports. Client options such as `WithAPIKey` are in a separate package, `option`, beneath that path:

```go
import (
    "context"

    "github.com/anthropics/anthropic-sdk-go/v2"
    "github.com/anthropics/anthropic-sdk-go/v2/option"
)

client := anthropic.NewClient(
    option.WithAPIKey("your-api-key"),
)
ctx := context.Background()
```

Passing a key this way is only for when a specific key must be injected. For local development, a bare `anthropic.NewClient()` is preferred, since it resolves credentials from the environment and needs no hardcoded key.